`SessionEnd` is the Claude Code hook event that runs when a session ends. It suits cleanup tasks, logging session statistics, and saving session state. The event has no decision control, so a `SessionEnd` hook can't stop the session from terminating. Claude Code also discards the hook's JSON output fields, such as `systemMessage`, which means the hook's value lies in the actions it performs rather than in anything it returns.